Claude Skills, which package a person's proven way of doing a task so that Claude applies it automatically, are offered on six plans: Free, Pro, Max, Ultra, Team and Enterprise. Being on one of those plans is not the only requirement. The setting named Code execution and file creation must also be turned on, since a Skill runs inside Claude's secure sandboxed computing environment.